`assignPhoneNumbersSLG` is the Zoom Phone API operation that assigns phone numbers to a shared line group (SLG). It has two counterparts with different reach: `deletePhoneNumbersSLG` unassigns all of the group's phone numbers, and `deleteAPhoneNumberSLG` unassigns only the one given by `phoneNumberId`. The Phone reference of the partner-built Zoom plugin (anthropics/knowledge-work-plugins) gives these paths:

```
POST   /phone/shared_line_groups/{slgId}/phone_numbers                   assignPhoneNumbersSLG
DELETE /phone/shared_line_groups/{slgId}/phone_numbers                   deletePhoneNumbersSLG
DELETE /phone/shared_line_groups/{slgId}/phone_numbers/{phoneNumberId}   deleteAPhoneNumberSLG
```